Hana looks after internal systems at a recruiting agency. A colleague has asked to connect the agency's outreach software to Claude, and before agreeing she wants an exact inventory of the tools that come with it for her notes.

The software is lemlist, and its plugin listing in the Claude marketplace on claude.com has a Tools list with ten names:

- `create_campaign_with_sequence`
- `get_campaign_details`
- `get_campaign_sequences`
- `get_inbox_conversations`
- `get_lemleads_filters`
- `get_settings`
- `lemleads_search`
- `load_skill`
- `push_leads_to_contacts`
- `search_help_center`

Hana can copy these ten identifiers straight into her inventory. Five of them begin with `get_`, one begins with `create_` and one with `push_`, and the remaining three are `lemleads_search`, `load_skill` and `search_help_center`. The lemlist listing is at https://claude.com/marketplace/plugins/lemlist.